Someone who wants to use AI to launch, run and grow an online store, including one built on subscriptions, will find a plugin in the Claude marketplace aimed at that purpose. The plugin's listing says the platform behind it covers any ecommerce or subscription ecommerce business model and calls it "all-in-one." That platform, and the name under which the plugin appears, is Subbly.